**The single required header: `advisor-tool-2026-03-01`**

The header `advisor-tool-2026-03-01` is the one beta header that the advisor tool requires, and the Messages API is the only API for which it is listed. A Messages API request combines it with a tool of type `advisor_20260301` in `tools`, so that the executor model can consult a higher-intelligence advisor model mid-generation. Claude Managed Agents also supports an advisor, but it is configured in the agent's `multiagent` block, and this header is not listed for Managed Agents.